A health economist is filling in a spreadsheet and needs only one value, the chance that a study succeeds. She has no use for a written narrative and would like to skip it.

The Clinical Trial Forecast skill, from Anthropic's anthropics/life-sciences repository, allows this. It runs in five phases, where phase 4 builds the simulation model and phase 5 writes the report. Adding one line under RUN SETTINGS in the request that starts the run skips the report:

```
Stop after phase: 4
```

The forecast is then `pts_overall`, which stands for probability of technical success, and she reads it from this file in her run folder:

```
outputs/work/project/sim/results.json
```

Phase 5 is also the phase that checks and corrects each headline claim.